**Decision guide: scoping a `user_preferences` request in the Claude Compliance API**

The beta endpoint `GET /v1/compliance/organizations/{org_uuid}/user_preferences` returns two account-level texts for the current members of an Enterprise organization: "Instructions for Claude" and the "Global instructions" for Cowork. Its query parameters control who appears.

**You want only the people who wrote something.** Send no filter. The default listing is limited to members with at least one of the two values set.

**You want a row for everyone.** Set `include_unset=true`. Every current member is then listed, and each value that a member has not set appears as `null`.

**You care about a few known people.** Use `user_ids[]`, which accepts up to 10 users per request. A longer list has to be split over several requests. The IDs come from `GET /v1/compliance/organizations/{org_uuid}/users`. An entry that does not identify a current member of the organization simply matches nothing. Leaving the parameter out lists all eligible members.

**The same person belongs to several of your Enterprise organizations.** One lookup is enough to read their text. Because the settings live on the account, each Enterprise organization they belong to returns the same wording.

**You are choosing a page size.** The `limit` parameter defaults to 20 and can be set between 1 and 100, and `page` moves through the results. Members are listed by join order with the oldest first, so recent joiners are found toward the end of the listing.